**I've been downloading a public PDF in my Python script just to forward it to Claude. Can Claude take the web address instead?**

It can, where your platform accepts URL sources. Put a `document` block with a `url` source in the user message, followed by your question as a text block:

```python
client = anthropic.Anthropic()
message = client.messages.create(
    model="claude-opus-5-6",
    max_tokens=1024,
    messages=[
        {
            "role": "user",
            "content": [
                {
                    "type": "document",
                    "source": {
                        "type": "url",
                        "url": "https://assets.anthropic.com/m/1cd9d098ac3e6467/original/Claude-3-Model-Card-October-Addendum.pdf",
                    },
                },
                {"type": "text", "text": "What are the key findings in this document?"},
            ],
        }
    ],
)

print(message.content)
```

Base64-only platforms such as Amazon Bedrock won't take this form. It also fails if your organization admin has turned off PDFs by URL in the Claude Console.